An online bookkeeping product is getting two AI features: a streaming chat for quick questions and a long-running agent that sorts receipts. The architect wants to pick a platform on which cut-off, declined responses are covered for both pieces.

The feature in question is streaming refusals, where a safety classifier stops a response as it streams. Two platforms list it for both APIs: the Claude API and Claude Platform on AWS. On each, the status is Available in the Messages API and Beta in Managed Agents, for all models. Amazon Bedrock, Google Cloud and Microsoft Foundry list only the Messages API.

The two features detect a refusal differently. The chat looks for `stop_reason` `"refusal"` when the stream ends. The receipt agent reads the `session.status_idle` event and treats the turn as refused if `stop_details.type` or `stop_reason.type` is `"refusal"`.